**Q: Is there a concrete example of someone launching a business with Hostinger Horizons?**

Anthropic's case study describes a freelance graphic designer who had been frustrated by restrictive e-commerce platforms. The designer used Hostinger Horizons, Hostinger's AI website and app builder, to describe a clean, minimalist portfolio site with a shop section for art prints, including categories for different sizes and a checkout. Within minutes, Claude helped Horizons generate a fully functional e-commerce site with a product gallery and an integrated payment gateway. Dainius Kavoliunas, Head of Product for Hostinger Horizons, said: "This user was able to launch their business in a single afternoon, saving what would have been thousands of dollars and weeks of work with a traditional developer."